The quality checklist of the equity-research earnings command in Anthropic's anthropics/financial-services repository applies before delivery. It requires that earnings data come from the latest quarter and not be stale, that the beat/miss be quantified with specific numbers, and that all charts (8-12 in total) be embedded. It also requires clickable hyperlinks in the report's sources section, a source citation on every figure and table, clearly documented guidance changes, and the rating and price target stated upfront.